# Incident review: a nightly job that left an agent behind every night

**What happened.** A team ran a nightly report job in Python on Claude Managed Agents (beta). The script called `agents.create()` at the top and `sessions.create()` right after it. Each night added one more orphaned agent and spent the create latency for no benefit.

**How it surfaced.** An edited system prompt produced worse reports, and the team wanted to roll back and compare the old prompt with the new one. An agent is a versioned configuration, and rollback, side-by-side A/B tests and safe iteration all rely on versions of a single agent. The job had a fresh agent per run, so those options were unavailable.

**Cause.** Setup and runtime were mixed. Managed Agents requires the agent to be created once and referenced by every session afterward.

**Fix.** Creation moved into a guarded setup script. `load_setting` and `save_setting` are the team's own helpers, which could be backed by a config file, an environment variable or a secrets manager.

```python
# setup.py
agent_id = load_setting("agent_id")
if agent_id is None:
    # AGENT_CONFIG holds model, system, tools, mcp_servers, skills
    agent = client.beta.agents.create(**AGENT_CONFIG)
    save_setting("agent_id", agent.id)
    save_setting("agent_version", agent.version)
```

```python
# nightly.py
session = client.beta.sessions.create(
    agent=load_setting("agent_id"),
    **SESSION_OPTIONS,  # the job's other session settings
)
```

**Follow-up.** The setup script stores `agent.version` next to `agent.id`, since both values should be kept from the single `POST /v1/agents` call. The nightly script now only loads the ID and starts a session.